**We archived a federation rule a while back. I assumed I could still attach it to a workspace. Can I?**

No. Once a workload identity federation rule is archived, the Claude API's Add Federation Rule Workspace endpoint won't enable it for a workspace. A request to `POST /v1/organizations/federation_rules/{federation_rule_id}/workspaces` whose `federation_rule_id` points at an archived rule is rejected with HTTP status 400. If you see a 400 from this call, the archived state of the rule is one thing worth checking. To enable a rule for the workspace, pass the ID of one that is not archived and that belongs to the same organization as the workspace, which must be yours.